Beta status applies to workload authorization grants, the JWTs that identify an agent in Claude Managed Agents to an authorization server. On the Claude API, the beta header is `managed-agents-2026-04-01`. Access for testing a server is granted by request through https://claude.com/form/workload-authorization-grants. The feature isn't eligible for zero data retention (ZDR), with one exception: self-hosted Managed Agents under Legacy ZDR. Sessions are stateful resources, and their transcripts stay until you delete them.